**Onboarding note for a new on-call engineer: why our Claude API ceiling moves**

You will be tempted to treat our input tokens per minute (ITPM) and output tokens per minute (OTPM) rate limits as the amount we can send at any moment. A second control, the ramp limit, often sits below them. It caps how fast an organization's token usage on a model can grow, so a 429 can arrive while both ITPM and OTPM show headroom. The growth doesn't need to be sustained: a cluster of requests within a few seconds can count as a sharp increase.

Picture the ramp limit as a high-water mark plus an allowance. The mark is our highest per-minute usage of that model in the recent past. The allowance is called the step. In any minute we can go up to one step above the mark, and successful usage lifts the mark for the minutes that follow. The climb ends at our rate limit.

The limit also falls after a period of lower usage, but only as far as a floor called the starting amount. That floor holds even for a model we haven't called recently.

Please don't hard-code the step or the starting amount. Both differ between models, and both can change. When you are paged, read the error message, which usually gives three figures: the current ramp limit, the step, and the rate limit. Bring traffic to a level where requests succeed, keep it there, and then raise it by no more than one step each minute.